**`transform_schema()`: inputs and return value**

Either a raw JSON schema or a Pydantic model can be given to `transform_schema()`, a function in the `anthropic` Python package used with Claude's structured outputs. It moves constraints the API doesn't support into field descriptions and hands back the transformed schema. It doesn't send that schema, which sets it apart from `client.messages.parse()`.

```python
from anthropic import transform_schema

schema = transform_schema(Booking)  # Booking is a Pydantic model
print(schema)
```